For a recipe assistant written in Python, one developer wants a single helper that handles both first requests and cheaper retries after a refusal. Her draft has two nearly identical functions, because only the retry has a token to send.

One function is enough. Fallback credit on the Claude API bills a retry on another model at cache read prices when it carries the refusal's credit token. The feature is in beta, so calls go through `client.beta.messages.create` with the beta header `fallback-credit-2026-07-01` in `betas`. Writing `token or anthropic.omit` drops the `fallback_credit_token` parameter from the request whenever no token exists.

```python
def send(model, messages, token=None):
    return client.beta.messages.create(
        model=model,
        max_tokens=1024,
        cache_control={"type": "ephemeral"},
        messages=messages,
        fallback_credit_token=token or anthropic.omit,
        betas=["fallback-credit-2026-07-01"],
    )
```

The first request calls `send` with two arguments, and a retry adds the token as the third.